For consistent formatting across a generated Word document, the docx-js.md tutorial in Anthropic's Resume Generator demo prefers named styles to inline formatting. Formatting for a few words is defined once in `styles.characterStyles` and referenced by ID from a text run:

```javascript
characterStyles: [{ id: "myCharStyle", name: "My Char Style",
  run: { color: "FF0000", bold: true, underline: { type: UnderlineType.SINGLE } } }]

new TextRun({ text: "custom char style", style: "myCharStyle" })
```

Whole paragraphs work the same way through `styles.paragraphStyles` and `style: "myStyle"` on a `Paragraph`. These are the custom styles of the `docx` JavaScript library, each with an ID of the author's own.